# How to classify an AI system under each regime with `aia-generation`

In Step 3 of the `aia-generation` skill, from the AI Governance plugin in Anthropic's claude-for-legal repository, Claude is directed to research every regulatory regime that applies to the system under assessment. The result feeds the AI impact assessment (AIA), which is a draft for attorney review. The work for each regime runs as follows.

1. Identify the regime's own tier taxonomy, for example prohibited / high-risk / limited / minimal, or whatever equivalent it uses.
2. Find the criteria for each tier and cite primary sources with pinpoint references.
3. Place the system in a tier according to its function, the parties it affects and how consequential its decisions are.
4. Look for prohibited practices. Any possible match counts as critical and is flagged immediately.
5. Check the transparency duties that hold at every tier: disclosing that a user is interacting with AI, labeling AI-generated content, and giving notice to people subject to automated decisions.
6. If the company is a builder providing a general-purpose or foundation model, check provider-level obligations such as technical documentation, training data transparency, copyright compliance and systemic-risk testing.
7. Ask whether a separate fundamental-rights impact assessment (FRIA) is required. According to the skill, EU AI Act Art. 27 requires one for certain deployers of high-risk AI systems: public bodies, private entities providing public services, and certain creditworthiness and insurance-risk-assessment use cases. A required FRIA, or another regime's equivalent, is flagged as its own deliverable, and the AIA does not stand in for it.

One caution applies throughout. Internal-only systems should not be presumed out of scope, since the skill holds that most regimes treat employee data as personal data and employee monitoring as consequential. The specific rule has to be verified.